With Claude for Foundation Models, a beta Swift package for Apple's Foundation Models framework, model selection is left to the app. Each `LanguageModelSession` receives whichever model the app passes to it, so one session can run on Claude while another runs on Apple's on-device model. A session built as shown here uses Claude:

```swift
let claude = ClaudeLanguageModel(
  name: .sonnet5,
  auth: .apiKey(ProcessInfo.processInfo.environment["ANTHROPIC_API_KEY"] ?? "")
)
let session = LanguageModelSession(model: claude)
```